Windsor.ai, the name behind the Windsor.ai for Social Media connector in the Claude marketplace, is independent, according to the connector's listing. The listing states that Windsor.ai is "not affiliated with or endorsed by connected platforms." The platforms that this connector links to are Instagram, Facebook, TikTok, YouTube, LinkedIn, Threads and Google Business Profile.